# Code review: a hand-written event handler for the Claude Messages stream

A teammate calls the Claude Messages API directly with `"stream": true` and dispatches on each server-sent event's parsed JSON data in Python:

```python
KNOWN = {"message_start", "content_block_start", "content_block_delta",
         "content_block_stop", "message_delta", "message_stop"}

def handle(data):
    if data["type"] not in KNOWN:
        raise ValueError("unexpected event")
    process(data)
```

**What is right.** The six names cover the core flow: one `message_start`, potentially several content blocks (a `content_block_start`, possibly many `content_block_delta` events, a `content_block_stop`), at least one `message_delta`, and a `message_stop`.

**Comment 1: pings crash it.** A stream may contain any number of `ping` events, with data `{"type": "ping"}`, at various points in the response. This handler raises on the first one.

**Comment 2: real errors lose their detail.** The API occasionally reports a failure inside the stream. Under high usage it can send an `overloaded_error`, the streaming counterpart of an HTTP 529 on a non-streaming request:

```sse
event: error
data: {"type": "error", "error": {"type": "overloaded_error", "message": "Overloaded"}}
```

The current code replaces that information with "unexpected event".

**Comment 3: new event types break it.** The Claude API versioning policy allows new event types to be added, and client code should cope with unfamiliar ones gracefully.

A revision that addresses all three:

```python
def handle(data):
    if data["type"] == "error":
        raise RuntimeError(data["error"])
    if data["type"] in KNOWN:
        process(data)
    # ping and unknown event types are skipped
```

**Comment 4: consider an SDK.** Anthropic recommends its client SDKs for streaming mode. Handling these events by hand is the job of a direct API integration, so confirm that this project needs one.